**Q: Legacy outages: does modernizing help?**

Anthropic's Code Modernization Playbook says it does, through high-availability architectures. The problem it describes is the single point of failure, meaning one component whose breakdown takes much more down with it. According to the playbook, such weak points plague legacy systems, where the failure of a single component could bring down entire business operations for hours or days. The playbook's claim is that high-availability architectures eliminate these single points of failure, and it lists this under risk reduction, one of the returns of code modernization.